Often the earliest visible hint of trouble with a local Model Context Protocol (MCP) server is an outbound connection to a place it was not expected to contact. For servers that cannot work without the network, you therefore want two things: traffic held to the expected destinations, and a log of attempts to go elsewhere. An egress proxy with a domain allowlist provides both, as does an outbound-filtering firewall. To go further, use a proxy to keep a separate allowlist per server and raise alerts on destinations outside it.